**Q: We operate self-hosted runners for Claude Code on the web. What did the early December 2026 release give admins?**

Claude Code 2.1.334 (December 1, 2026) brought three additions. The self-hosted runner's orchestrator gained `--health-host 127.0.0.1` for its health and metrics pages. In Claude Code on the web, `/status` in your sessions on self-hosted environments began showing the environment and machine names and IDs, with a copy button for each ID. A self-hosted environment's admin details also gained a warning that appears when some runners are too old for a model. That warning names the model and the minimum Claude Code version, which tells you how far those runners need to be updated.